Jaime DeLanghe, Chief Product Officer at Slack, approaches working with a fleet of specialized Claude agents socially rather than technically: "I like to think that agents are kind of like coworkers." Just as human teammates have roles and responsibilities, agents should have clear goals and focus areas. She says that if an agent's value feels mandated rather than clearly felt and understood by the people using it, it is hard to remember what the agent is for.